**Q: Does Claude Code's updater have a time limit? My connection never dropped, it's just slow, and I got `Download timed out: exceeded the total deadline`.**

Yes, the limit is 10 minutes. When `claude install` or `claude update` fetches the Claude Code binary over a connection that stays up but hasn't completed the download within that time, it fails with exactly that message. This differs from `The connection dropped while downloading the update`, which appears when the connection actually closes. For the timeout, run `claude update` again from a network that is faster or less throttled. The proxy steps also apply to both messages: set `HTTPS_PROXY` first if your network requires a proxy, and if a corporate proxy keeps closing the transfer, have your network team permit the full download from `downloads.claude.ai`.